# Federation issuers in the Claude API

A federation issuer is an organization's record of an external identity provider that it trusts. An administrator creates the record with the beta Create Federation Issuer endpoint, `POST /v1/organizations/federation_issuers`. From then on Anthropic trusts that OIDC issuer for workload identity federation (WIF) in the organization.

The response is a `BetaFederationIssuer` object, marked by `type: "federation_issuer"` and a tagged `id`. The trust that it records applies to the jwt-bearer grant of RFC 7523, in which a JWT is presented as an assertion in a token exchange. Three properties of the record bear on that exchange.

**Who issued the token.** An incoming JWT names its issuer in the `iss` claim, and the record's `issuer_url` must equal that claim exactly.

**Which keys verify the signature.** The `jwks` field determines how the signing keys are obtained, and its `type` picks the method. With `discovery`, keys are resolved through the issuer's OIDC discovery document. With `explicit_url`, they are fetched from a fixed JWKS URL. With `inline`, the administrator provides a static key set. A request that leaves `jwks` out gets OIDC discovery.

**Whether a token can be replayed.** The `check_jti` setting controls single-use enforcement of the JTI, the value in a token's `jti` claim. It defaults to true, so replay protection is on unless the administrator turns it off. The protection has a limit: it covers only assertions that carry a `jti` claim. A token from the same issuer without that claim is accepted with no single-use enforcement, even when `check_jti` is true.